**Getting the Kotlin language server that Claude Code uses**

To use language server features in Kotlin files, Claude Code needs `kotlin-lsp` on the `PATH` along with an enabled plugin. The Kotlin LSP project is hosted at github.com/Kotlin/kotlin-lsp, and its CLI (command-line tool) is installed with `brew`:

```bash
brew install JetBrains/utils/kotlin-lsp
```

Running this command is the installation step given for the kotlin-lsp plugin in Anthropic's `claude-plugins-official` repository.